Which Claude Platform API paths are affected when Managed Agents is described as ineligible for HIPAA and for zero data retention (ZDR)? First, the terms themselves: HIPAA ineligibility spans all sub-features of Claude Managed Agents (beta), outcomes included, while ZDR ineligibility has one exception, self-hosted Managed Agents under Legacy ZDR. The paths correspond to agents, sessions and environments. Written exactly, the applicable endpoints are `/v1/agents`, `/v1/sessions` and `/v1/environments`.